**Which Anthropic-specific headers does listing federation rules take, and are they mandatory?**

There are two, and both are optional. The List Federation Rules endpoint of the Claude API (`GET /v1/organizations/federation_rules`, beta organization API) accepts `anthropic-version`, a string, and `anthropic-beta`, an array of AnthropicBeta values. A typical request sets the version header and omits the beta header:

```bash
curl https://api.anthropic.com/v1/organizations/federation_rules \
    -H 'anthropic-version: 2026-10-21' \
    -H "Authorization: Bearer $ANTHROPIC_API_KEY"
```

Authentication is a separate matter and is required: the bearer value must be an OAuth access token with the `org:admin` scope, and Admin API keys are not accepted.